Vertiso Memory, the portable memory layer for AI agents listed as a plugin in the Claude marketplace, is available worldwide according to its listing. Two exceptions apply. It is not available where applicable law prohibits it, and it is not available where its service providers do not support it.